Deciding what to hand off next is a natural question for anyone using Claude Cowork, since the product is about delegating real work rather than only chatting. Ideas for that decision are available in the Claude use-case library. The approach suggested by the Claude Academy Cowork course is to set the library's filter to Claude Cowork and look there for inspiration.